**Token problem in the middle of an MCP tool call with a `wag` credential: which event do I watch?**

Watch `agent.mcp_tool_result`. In Claude Managed Agents, a `wag` credential is a workload authorization grant (beta), for which Anthropic obtains access tokens on the agent's behalf. If Anthropic can't obtain a valid token during a tool call, or the MCP server turns the token down, the session emits an `agent.mcp_tool_result` event with `is_error` set. The field is named `isError` in the Java and PHP SDKs and `IsError` in the C# and Go SDKs.

Successful tool output arrives in the same event type, so check the flag. Failures that happen earlier, while the session is connecting to the server, show up as a `session.error` event instead.